An architecture studio is building a tool that reads long project specifications together with scanned floor plans and writes a review. The developer has been cutting the specifications into small pieces, and he wants to know how much he can send at once and how long the review may be.

Claude Sonnet 5.6 (`claude-sonnet-5-6`) has a context window of 1M tokens, and on the synchronous Messages API it can write up to 128K tokens of output. It accepts text and images, so the plans can go in alongside the specifications. Its output is text only, which suits a written review but not a redrawn plan.

October 2026 is both the training data cutoff and the reliable knowledge cutoff of Claude Sonnet 5.6, the latter being the date through which its knowledge is most extensive and reliable. Newer building rules belong in the prompt.